**Q: Steps to let people log in to my product with their Claude account? And how do I make it available to everyone?**

The feature is Signing in with Claude, part of Claude Platform OAuth (beta). Begin by setting up your OAuth app, your product's registration with Anthropic, for sign-in. After that there are two entry points you can offer: people can sign up from your connector, or they can sign in from your product.

Reaching everyone takes a further step. For any Claude user to be able to use the app, you publish it for review. The full sequence is to configure the app for sign-in, build the connector sign-up or the in-product sign-in, and publish for review when you want it open to all Claude users.